`client.messages().countTokens(...)` is the token counting call in the Claude Java SDK. It takes a `MessageCountTokensParams` object, imported from `com.anthropic.models.messages`, whose builder sets the model and the messages to count. Calling `.inputTokens()` on the result gives the number of input tokens as a `long`.

```java
import com.anthropic.models.messages.MessageCountTokensParams;

long tokens = client.messages().countTokens(
    MessageCountTokensParams.builder()
        .model("claude-opus-5-6")
        .addUserMessage("Hello")
        .build()
).inputTokens();
```